A new Claude Desktop release is out, and Rashid, who looks after a railway planning team, has updates frozen on macOS, Windows, and Linux laptops. The team works over SSH on several kinds of Linux host with preinstalled programs. He wants everyone upgraded without locking anyone out of a server.

With updates held through `disableAutoUpdates` and `sshHostProgramsPreinstalled` on, hosts come first and devices second. For each new release, Rashid follows three steps:

1. Install and check the release's two programs, the remote server and Claude Code, on every host, beside the old versions.
2. Update one pilot device for each operating system, and have each pilot user start a session on each kind of host.
3. Update the other devices.

The old versions stay in `/usr/libexec/claude-desktop-ssh` until every device has updated and nothing runs from the old files.